At a drive-through restaurant, a voice-ordering system asks Claude Fable 5.2 for the quickest possible replies. When a call fails, the code copies the request, swaps the model to Claude Opus 4.8 and tries again. Every one of those second attempts comes back as an error.

The copied request still carries `speed: "fast"`, the Messages API setting that opts in to fast mode. Claude Fable 5.2 supports fast mode. Claude Opus 4.8 doesn't, and it returns an error for any request that includes the setting. The retry has to drop the field as well as change the model:

```python
retry = dict(request)
retry["model"] = "claude-opus-4-8"
retry.pop("speed", None)
```

The same rule covers any other traffic the ordering system still sends to Claude Opus 4.8: leave `speed` out of it.